Before writing any code, Samuel, a developer for a sports league, has several open questions about his connector for AI models. What should he call it and its operations? Should results come back as data or as formatted text? How should it connect?

These topics fall under the MCP Best Practices guide, one of the reference files of the mcp-builder skill in Anthropic's anthropics/skills GitHub repository. The skill guides the building of MCP (Model Context Protocol) servers, which let LLMs interact with external services through tools. It describes the guide as universal MCP guidelines and places it among the core documents to load first. The guide covers:

- server and tool naming conventions
- response format guidelines (JSON vs Markdown)
- pagination best practices
- transport selection (streamable HTTP vs stdio)
- security and error handling standards